# Design note: what an `ant apply` project owns

`ant apply` (`ant` CLI 1.30.0 or later) manages Claude API resources from files, and the boundary of its control is the lockfile, `claude-lock.json`. This note sorts our resources by their side of that boundary.

**Inside the lockfile.** A bare `ant apply` reconciles all tracked files. When run at a terminal, it also shows untracked resource files beneath the lockfile's directory and offers to add them. We change these resources through files only. If one is edited, archived or deleted in the Claude Console, the next plan closes with `This plan cannot be applied:` plus the reason, and the command exits with `refusing to apply`. The `--force` flag then overwrites the edit or creates a replacement.

**Outside, but referenced.** Another team's agent or skill is written by ID (`agent_...`, `skill_...`) in place of a path. A value in another form, such as `{type: anthropic, skill_id: xlsx}`, is passed to the API exactly as written.

**Skills sourced from GitHub.** We reference these with a URL shaped like `https://github.com/<owner>/<repo>/tree/<branch>/<dir>`; a directory of Anthropic's open-source repository `https://github.com/anthropics/skills` is one option. `ant apply` downloads the directory, uploads it and holds it at the resolved commit. We move that pin by running with `--upgrade`. Private repositories require `GITHUB_TOKEN`.

**Existing agents.** There is no adoption step. An agent made in the Console or through `ant beta:agents create` has no entry in our lockfile, and applying a file that describes it would yield a duplicate. If we only need to use such an agent, we reference its ID. If we want to manage a Console agent as code, we start from its **Export as code** download, whose included `claude-lock.json` makes an apply update the original resources.